**Who checks Claude's actions in auto mode on Bedrock**

Before Claude's actions run in auto mode, Claude Code on Amazon Bedrock asks Amazon Bedrock to check them, and it does so by default. These reviews are called auto mode checks. Coverage of subagents depends on the model. A subagent on Haiku 4.5 or Opus 4.5 is checked only with Claude Code v2.1.341 or later, and one on Sonnet 4.5, Opus 4.1, or an older model isn't sent for checking.